**Ranking hosts for a birdwatching field companion**

A birding app wants the widest choice of Claude models that can shorten a day-long sighting chat without interrupting it. The capability is background compaction, a Messages API beta (header `compact-2026-09-04`) in which a summary is written while the conversation goes on. The number of listed models differs by platform:

| Platform | Models |
| --- | --- |
| Claude API | 18 |
| Claude Models on Google Cloud (Google managed) | 17 |
| Microsoft Foundry (hosted on Anthropic) | 17 |
| Amazon Bedrock (bedrock-runtime) | 16 |
| Claude Platform on AWS | 14 |
| Amazon Bedrock | 11 |
| Microsoft Foundry (hosted on Azure) | 7 |

The Claude API offers the most. Similar names hide different counts: the two Bedrock entries are five models apart, and the two Foundry hostings ten apart. The status is beta on all seven.